ListMemoryStores returns the memory stores in Claude Managed Agents (beta), where a memory store is persistent, workspace-scoped memory that outlasts a session. It accepts three filters. `include_archived` concerns archived stores, while `created_at_gte` and `created_at_lte` set lower and upper bounds on creation time. The call uses the memory beta header rather than the general Managed Agents one.

```http
GET /v1/memory_stores
anthropic-beta: agent-memory-2026-07-22
```